Finished matters stay readable for retention and conflicts purposes in Anthropic's ip-legal plugin (claude-for-legal repository), because, in the words of its matter-workspace skill, "Archiving is not deletion". An archived matter is readable but not active. Its folder is relocated from `matters/<slug>/` to `matters/_archived/<slug>/`, and the date of closing is entered in `history.md`, the matter's dated log. The subcommand that performs this is `close <slug>`, where the slug names the matter.